A mounted memory store is outside the scope of the Claude API restrictions on limited sandboxes in Claude Managed Agents (beta). The memory store restrictions apply only to Claude API calls, such as a request from sandbox code to delete a memory store. A store that is mounted in a cloud sandbox with `limited` networking keeps working.